**Get Deployment Run on Google Cloud (Anthropic managed)**

Get Deployment Run, the beta Managed Agents endpoint that returns the record of one deployment execution, uses the host `claude.googleapis.com` on Google Cloud (Anthropic managed). The URL contains the project, the location `global` and the workspace, followed by `/invoke` and the endpoint path. A gcloud access token serves as the bearer credential.

```bash
curl https://claude.googleapis.com/v1/projects/$ANTHROPIC_GOOGLE_CLOUD_PROJECT/locations/global/workspaces/$ANTHROPIC_GOOGLE_CLOUD_WORKSPACE_ID/invoke/v1/deployment_runs/$DEPLOYMENT_RUN_ID \
    -H 'anthropic-version: 2026-10-21' \
    -H 'anthropic-beta: managed-agents-2026-04-01' \
    -H "Authorization: Bearer $(gcloud auth application-default print-access-token)"
```